A first reply to a customer with a billing problem, such as a double charge for a subscription, can either settle the matter or set an expectation for when it will be settled. When the problem is straightforward, the reply supplies the resolution details. When it is complex, the reply says that the account is being reviewed and fills in a `[timeframe]` placeholder for the answer. Both versions start by recognizing that such issues need prompt attention. This structure is the billing initial-response template of `/ticket-triage`, a skill in Anthropic's customer-support plugin in anthropics/knowledge-work-plugins.